**When a network block actually stops the fast mode check**

Blocking direct access to `api.anthropic.com` doesn't always break the check that Claude Code runs to learn whether an organization can use fast mode, the high-speed and higher-priced configuration, on the Anthropic API. If another permitted route reaches that host, the block doesn't fail the check; the failure comes when the host stays unreachable by that route too. The route that the availability check takes, when one is set up, is the configured HTTP proxy.